Shift rosters written by a Claude agent have to reach a tram depot's disk, and the collector job is rerun several times a day, so a local copy often exists already. The agent runs in Claude Managed Agents (beta).

In the Anthropic Java SDK, `client.files().download(fileId)` fetches a session file. Note the path: `client.files()`, with no `beta()`. Open the download in try-with-resources so that it is closed afterwards, and hand `download.body()` to `Files.copy`.

```java
import java.nio.file.Files;
import java.nio.file.StandardCopyOption;

try (var download = client.files().download(entry.id())) {
    Files.copy(download.body(), outDir.resolve(entry.id()), StandardCopyOption.REPLACE_EXISTING);
}
```

Here `entry` is an item from the session's file listing that passed the `downloadable()` check, and `outDir` is the depot's target folder. `outDir.resolve(entry.id())` names the copy by file ID rather than by a name that the agent or uploader picked. `REPLACE_EXISTING` overwrites the earlier copy, which suits the repeated runs.